**`cacheScope` and private testing of a new connector tool**

`cacheScope` is a value that an MCP server sets in its `tools/list` responses, the responses that tell Claude which tools a connector offers. To test a new file transfer tool privately, set `cacheScope` to `"private"` in all of the server's `tools/list` responses, and include the new tool in those responses only for your test accounts. Otherwise the default applies: once you deploy a tool, everyone who uses the Claude connector can see it. File transfers rely on an experimental MCP extension, so expect breaking changes.